Access Transparency is switched on permanently for any Claude Platform workspace where Enterprise Frontier Safeguards (EFS) gets turned on, new or existing. Its job is to record when Anthropic personnel access covered data. Recording may not begin right away, since the feature might record nothing for up to 2 hours after it turns on.